**Just checking before I write the code: a Zoom cloud recording's download link needs a token attached, doesn't it?**

It does. Download URLs require authentication, according to the REST API recordings reference of the Zoom plugin in Anthropic's knowledge-work-plugins repository. The reference describes taking the download URL from the recording files and then calling it with an access token as a query parameter:

```bash
# Get download URL from recording files
GET {download_url}?access_token={token}
```

Here `{download_url}` is the URL taken from the recording file, and `{token}` is your access token, passed as `access_token`. The reference lists `recording:read` as the scope needed to view or download recordings.